Members of a grants team still can't use Claude, and Helen, who owns their organization in Claude for Government, has read only the step at the top of her setup checklist. It is waiting on someone else, so she assumes that there is nothing more to learn until that person acts.

There may be more on the same screen. The **Readiness** page, at **Settings > Readiness** in the organization admin portal, features the first unfinished required step along with the reason it is blocked. Any other unfinished steps are listed under **Also review**, each with its own reason. Those should be checked too when members can't use Claude. Helen reads through **Also review** while she waits, since some checks, such as assigning seat tiers to members on the Users page when a seat is free, are ones an organization owner can clear.